**Testing self-hosted Claude Managed Agents against Amazon Bedrock on my laptop before it ships. Will my AWS profile work, and what changes in production?**

On a workstation, `AWS_PROFILE` can supply the credential, and so can `AWS_ACCESS_KEY_ID`. With `inference.provider` set to `bedrock`, the server signs its calls with whatever the AWS SDK's default credential chain finds on the host. In a deployed environment, the same chain can find a task role or a pod identity.

The credential still has to reach the server. With Docker Compose, pass each variable and file to it. On Kubernetes, use workload identity, since the server chart passes no AWS variables. In every case, enable the models that your agents use in the AWS account.